**Q: I figured that if a package registry is allowed by default in Claude Code cloud environments, the matching SDK must be on the machine. So why is there no .NET SDK in my session?**

Network access and installed software are separate things. The default allowlist is the set of domains, including package registries, that a Claude Code cloud session can reach under **Limited** network access. It doesn't determine what is on the VM. Toolchains outside the pre-installed list, such as the .NET SDK, aren't pre-installed even when their package registries are on that allowlist.

Install the SDK with a setup script, which you configure on the cloud environment and which runs before Claude starts working. Asking Claude to install packages mid-session is also possible, but those installs don't carry over to other sessions.